**I removed a tool by mistake while a call to it awaited confirmation. The call doesn't show as closed yet. If I approve it quickly, will it run?**

No. On the primary thread of a Claude Managed Agents session (beta) with async tools, updating the agent's tools to remove the tool of a waiting call leads the server to close that call. The close can be delayed until the thread next runs, for instance after your next `user.message`, but confirming during that gap doesn't allow the call. Once it closes, the script gets the error and keeps going rather than ending. That also means the session can switch to `running` even though you sent no event.